**Reviewers will ask how the statistics were done. How can I check what Claude actually did to my gene expression data?**

Ask Claude to show its computational methods. Either of these requests works:

- "show me the code"
- "explain your analytical approach"

The answer lets you verify that Claude is using statistical methods appropriate for your data type. Checking this builds your confidence in the results, and it gives you what you need to explain the analysis to reviewers. If Claude has just produced a heatmap and a pathway enrichment analysis from your differential expression files, you can send either phrase as a follow-up message.